Before deploying anything, a hobbyist wants to try her birdwatching-log summarizer on her laptop. Her Google Cloud project is already set up for Claude Models on Google Cloud (Anthropic managed), but the Python script has no way yet to prove who she is.

She signs in once with Google's CLI and installs the SDK:

```bash
gcloud auth application-default login
pip install -U "anthropic[google_cloud]"
```

The login stores Application Default Credentials, which is where the platform's SDK clients obtain a Google access token. With `ANTHROPIC_GOOGLE_CLOUD_PROJECT` and `ANTHROPIC_GOOGLE_CLOUD_WORKSPACE_ID` set, the beta client needs no credential arguments:

```python
from anthropic import AnthropicGoogleCloud

client = AnthropicGoogleCloud()
```

Signing in isn't sufficient alone. The Google identity she logged in with must hold `roles/claude.user` on the project, since Google Cloud IAM controls access on this platform.